In a travel company's mobile app, tapping the support button does nothing, and the mobile developer cannot tell why Zoom's component stays silent. "Common Drift and Breaks", the Contact Center troubleshooting guide in the Zoom plugin, files this under a native service not responding and offers three likely causes. SDK initialization may have executed too late. The channel item may be wrong, which the guide describes as an `entryId` versus `apiKey` mismatch. Or the listeners or delegates may have been attached after the service started. Two of the three concern ordering, so the developer looks at when init runs and when listeners are attached, then at which identifier the item uses. The Zoom plugin is a partner-built Claude plugin kept in the GitHub repository anthropics/knowledge-work-plugins.